**Code review: a Python handler for Claude's bash tool**

This handler answers `tool_use` blocks from the Claude API bash tool (`bash_20250124`). `BashSession` is the application's own class wrapping a bash process.

```python
def handle(content):
    session = BashSession()
    output = session.execute_command(content.input.get("command"))
    return {"type": "tool_result", "tool_use_id": content.id, "content": output}
```

**1. A new shell on every call discards state.** The session should persist so that environment variables and the working directory carry over. Consider this sequence:

```python
commands = [
    "cd /tmp",
    "echo 'Hello' > test.txt",
    "cat test.txt",  # The session is still in /tmp
]
```

The last two commands run in `/tmp` only if all three share one session. Create the session once and reuse it.

**2. Output is unbounded.** A large result can cause token limit issues. The API doesn't truncate tool results, and it rejects an oversized request. Shorten the output first:

```python
def truncate_output(output, max_lines=100):
    lines = output.split("\n")
    if len(lines) > max_lines:
        truncated = "\n".join(lines[:max_lines])
        return f"{truncated}\n\n... Output truncated ({len(lines)} total lines) ..."
    return output
```

By default the helper keeps the first 100 lines and appends a note with the total line count.

**3. Secrets pass straight through.** Credentials or other secrets in `output` would be sent to Claude unchanged. Redact them before building the result.

**4. Failures are never flagged.** When `output` is `bash: nonexistentcommand: command not found` or `bash: /root/sensitive-file: Permission denied`, return that text as `content` and add `"is_error": True` (JSON `true`) so the call is marked as failed. A broken session is reported the same way.